The worker-classification skill in Anthropic's employment-legal plugin (claude-for-legal repository) checks `## Matter workspaces` in the practice-level CLAUDE.md. If the feature is disabled, the default for in-house users, it relies on practice-level context. If it is enabled and no matter is active, Claude asks the user to run `/employment-legal:matter-workspace switch <slug>` or say `practice-level`. Claude loads the active matter's `matter.md` and writes outputs to the folder below, and it is told never to read another matter's files unless `Cross-matter context` is `on`.

```
~/.claude/plugins/config/claude-for-legal/employment-legal/matters/<matter-slug>/
```